**Narrowing a deployment list by agent or creation time**

A Terraform configuration that needs only one agent's Claude Managed Agents deployments, or only those created in a certain period, can filter them in the Anthropic provider's `anthropic_beta_deployments` data source. Filtering by agent uses `agent_id`. The lower time bound is `created_at_gte` and the upper one is `created_at_lte`. A deployment created exactly at either boundary is returned, since each bound includes the time it names.

```hcl
data "anthropic_beta_deployments" "recent" {
  agent_id       = var.agent_id
  created_at_gte = var.since
}
```